**Time zones for session-scoped scheduled tasks**

Session-scoped scheduled tasks in Claude Code run in the time zone of the machine or container that runs Claude Code. A 5-field cron expression is read in that zone:

```text
0 9 * * *
```

This schedule means 9am in the machine's or container's time zone. Claude Code can start a recurring task late to keep many sessions from calling the API at once, by up to 30 minutes for a daily schedule.